**Q: I'm new to the claude-for-legal plugins and a bit nervous. If I ask Legal Builder Hub to remove a skill, does it just start deleting things, or do I get to see what's going first?**

You get to see it first. Under the `uninstall` skill's third safety rule, "Confirm before removing files," Claude is instructed to show you every path that will be deleted before any deletion happens. It is then to proceed only on an explicit `yes` from you. Without that `yes`, the skill gives Claude no permission to remove the files, so you can review the full list of paths and stop there if something looks wrong.